**Q: We hand out most Claude Desktop on 3P settings from our bootstrap server. I added the proxy keys to its response and nothing changed on the clients. I can't find them in the Admin Console either. What am I missing?**

Both proxy keys, `egressProxyUrl` (a fixed HTTP proxy) and `egressProxyPacUrl` (a proxy auto-config file), are MDM only. That label means you can set them in just two places: an MDM profile or the local configuration file. When a bootstrap server's response includes them, Claude Desktop ignores them, which explains what you saw. They are also not available in the Admin Console. Move the proxy key out of the bootstrap response and into your MDM profile or the local configuration file.